**Decision guide: which Claude API endpoint reads or writes a workspace's service account members?**

Four of the Claude API's workspace service account endpoints use `GET` or `POST`. Each method appears twice, so the method alone does not identify the operation. What separates them is whether the path ends with a `{service_account_id}`.

*To see the service account members of a workspace,* choose List Service Account Workspace Members. It takes only the workspace ID: `GET /v1/organizations/workspaces/{workspace_id}/service_accounts`.

*When one particular member is of interest,* Get Service Account Workspace Member is the match. It keeps the `GET` method and appends the account's ID: `GET /v1/organizations/workspaces/{workspace_id}/service_accounts/{service_account_id}`.

*For a new membership,* call Create Service Account Workspace Member. Its path is identical to List's, but the method changes: `POST /v1/organizations/workspaces/{workspace_id}/service_accounts`.

*Changing an existing membership* calls for Update Service Account Workspace Member. Update is a `POST` as well, sent to the path that Get uses: `POST /v1/organizations/workspaces/{workspace_id}/service_accounts/{service_account_id}`.

| Method | Path without `{service_account_id}` | Path with `{service_account_id}` |
|---|---|---|
| `GET` | List | Get |
| `POST` | Create | Update |

The choice of endpoint does not change the credential. List, Get, Create and Update each require an OAuth access token with the `org:admin` scope, and none of them accepts an Admin API key. The token comes either from `ant auth login --scope org:admin` or from a workload identity federation rule.